A program manager at a software vendor has heard in a meeting that the Model Context Protocol (MCP) now ships its specification on a fixed rhythm. Before she repeats that in a planning memo, she wants to cite the decision itself and confirm that it was actually adopted.

The document to cite is SEP-3398, titled "Release Cycle Updates". It is an MCP proposal (a SEP) of type Process, and its purpose is to establish a predictable release cycle for the MCP specification. Kurtis Van Gent wrote it and also sponsored it on behalf of the Core Maintainers. The proposal was created on 2026-09-17 and accepted on 2026-10-14, and its status is Accepted. Her memo can point readers to pull request #3398 in the modelcontextprotocol/modelcontextprotocol repository on GitHub.